**Reading a batch listing loop line by line (Claude Go SDK)**

Seven lines of Go print the IDs of existing Message Batches, the asynchronous jobs that the Claude API processes at 50% of standard prices:

```go
iter := client.Messages.Batches.ListAutoPaging(ctx, anthropic.MessageBatchListParams{Limit: anthropic.Int(20)})
for iter.Next() {
    fmt.Println(iter.Current().ID)
}
if err := iter.Err(); err != nil {
    log.Fatal(err)
}
```

*Line 1, the method.* `ListAutoPaging` belongs to `client.Messages.Batches`, the same service that creates batches with `New`, polls them with `Get` and reads their output with `ResultsStreaming`. That service also has `Cancel`, which cancels a single batch given its ID. `ListAutoPaging` is the method for walking over batches that already exist.

*Line 1, the argument.* Listing options go in `anthropic.MessageBatchListParams`. The `Limit` field receives its value through the `anthropic.Int` helper, so the number 20 is written `anthropic.Int(20)`.

*Line 1, the left-hand side.* Only `iter` is assigned. There is no `err` to inspect at this point.

*Lines 2 to 4.* `iter.Next()` controls the loop, and `iter.Current()` yields the batch at the current position. Its `ID` field is what gets printed.

*Lines 5 to 7.* A listing failure is reported by `iter.Err()`, which is read after the loop has finished. A program that drops these lines never sees that error.

`Cancel` handles errors in a different place. It returns the batch together with an `err`, and the `if err != nil` check comes directly after the call. Code that both lists and cancels therefore has two kinds of check: one after the loop for the iterator, and one after each cancellation call.